A construction-estimating company wants a go/no-go checklist before anyone writes setup code. Its estimator sends Claude requests from one Google Cloud project, while the storage bucket sits in another. The team plans to use Enterprise Frontier Safeguards (EFS, in beta) on Google Cloud's Agent Platform and to set its Cloud Storage bucket and optional Cloud KMS key through the beta data controls API on the Claude API.

The checklist has three items. First, the company's Claude Console organization must be one that isn't managed through a cloud provider. Second, the company must prove that it owns each project that sends requests or holds a key or bucket, which here means both projects. Third, Anthropic must approve the setting of keys and buckets. The setup guide supplied by the Anthropic account team explains how to satisfy each requirement.